**How do I perform the opt-in for end-customer ZDR on Amazon Bedrock, and how can I tell it worked?**

Move all ineligible traffic out and wait for Anthropic to approve the AWS account. With the AWS CLI, first verify that the status reads `eligible`:

```bash
aws bedrock get-trusted-access-program \
  --program-identifier anthropic-zdr-platform \
  --region us-east-1
```

Next, opt in to zero data retention (ZDR):

```bash
aws bedrock put-trusted-access-program-account-enrollment \
  --program-identifier anthropic-zdr-platform \
  --opt-in enabled \
  --region us-east-1
```

A status of `enabled` means the account is opted in.

In the Amazon Bedrock console, return to **Trusted access programs** in the same account. After approval, the program's card shows **Opt in**. Click that, then confirm by clicking **Opt in** a second time.